**When did the new Claude Code projects come out, and who got them first?**

Anthropic announced the beta of Claude Code's redesigned projects on September 17, 2026. At launch, the beta was open to select Claude Code users on the Pro and Max plans, and Anthropic said more users would join over the following week. Access on day one therefore covered only part of the Pro and Max audience. In the redesigned version, a person describes what needs to get done and Claude manages the work, from scoping the request to assembling the result.